**Adding a parameter to a Claude tool partway through a chat**

Ten turns in, an app needs `get_weather` to accept a `unit` field. The entry in `tools[]` is left exactly as first sent, and the revised version travels in an appended `system` message, superseding the older one from there forward.

```python
{"role": "system", "content": [
    {"type": "tool_addition", "tool": {"type": "tool_definition", "definition": {
        "name": "get_weather", "description": "Get weather",
        "input_schema": {"type": "object", "properties": {
            "city": {"type": "string"},
            "unit": {"type": "string", "enum": ["celsius", "fahrenheit"]}}}}}},
]}
```

The block is a `tool_addition` holding a `tool_definition`, enabled by beta header `inline-tools-2026-09-15`. Supported platforms are Microsoft Foundry, Claude Models on Google Cloud (Anthropic managed), Claude Platform on AWS and the Claude API. Computer use and browser use tools are excluded while the beta lasts.